**`thread_limit_error` compared with the other run errors**

`thread_limit_error` means a workflow run, the execution of an agent-written program in Claude Managed Agents (beta), went over its limit on the agents that a workflow starts. Other limits use other types. The lifetime limit gives `timeout_error`. The server's remaining limits on workflows give `unknown_error`, which also appears when the server couldn't continue the run. Failing workflow code, or a broken workflow rule other than a limit, is reported as `program_error`.